At a car-wash franchise, support staff paste the billing key into Slack messages so that Claude can include it in its requests. The franchise's developer wants the key out of the chat and wonders how the calls would authenticate without it.

Claude Tag does the authenticating. The developer stores the key as a credential for `billing.example.com` in a Claude Tag Bundle, which holds credentials for outside services, and the Bundle is attached to the support channel. Claude then runs a command such as `curl` to call that host over HTTPS. Claude Tag allows the request and adds either the secret itself or an access token that it gets with the secret.

The developer can add the credential through the Claude Tag API, a beta for Claude Enterprise organizations only. Anyone who can work with Claude in that channel can have Claude use it.